**Is there something in Anthropic's knowledge-work plugins that drafts a change request for me, and how do I call it?**

Yes. The Operations plugin in Anthropic's GitHub repository anthropics/knowledge-work-plugins includes a skill named change-request, defined in the file `operations/skills/change-request/SKILL.md`. It creates a structured change management request with an impact analysis, a risk assessment and a rollback plan. You invoke it with the slash command `/change-request` followed by a description of the change, and its argument hint is `"<change description>"`. The usage line reads:

```
/change-request $ARGUMENTS
```

To get the skill, install the Operations plugin:

```bash
claude plugin marketplace add anthropics/knowledge-work-plugins
claude plugin install operations@knowledge-work-plugins
```